**Q: Screen sharing in the Zoom Video SDK for Web: which calls send, which view, which restrict?**

They are all on the `Stream` from `client.getMediaStream()`, as listed in the Zoom plugin's navigation guide. To share, use `startShareScreen(canvas, options?)`, `stopShareScreen()`, `pauseShareScreen()` and `resumeShareScreen()`; `isStartShareScreenWithVideoElement()` returns a boolean. To view a share, there are `startShareView(canvas, userId)` and `stopShareView()`, plus `attachShareView(userId, el?)` and `detachShareView(userId, el?)`, which both return a `VideoPlayer`. For state, `getActiveShareUserId()` returns a number, `getShareStatus()` returns a `ShareStatus`, and `getShareUserList()` returns `Participant[]`. The controls over sharing are `lockShare(isLocked)` and `setSharePrivilege(privilege)`.

```js
client.getMediaStream().startShareScreen(canvas);
client.getMediaStream().startShareView(canvas, userId);
```